A two-person team at a sportswear brand needs a 30-second spot, and the last time they made one with AI it took days of passing files between a script tool, an image generator, video and audio tools and an editor. They want to know whether one tool could shorten that.

Runway Agent, Runway's creative agent that uses Claude as its reasoning layer, is aimed at this problem. According to Runway, work that took its customers' teams days across several tools often comes together in hours with the agent. The reason is that the steps happen in one conversation: Claude reads the brief, plans the piece and directs 60+ media models, guided by skills written by Runway's in-house Technical Artists. The days-to-hours figure is Runway's own claim, and it says "often," so it describes a common result and makes no promise for every project.